**Side by side: Claude Haiku 4.5 and Claude Opus 5.6 on Claude Models on Google Cloud (Google managed)**

An application that calls both of these models through Google Cloud's Agent Platform meets several rules that depend on the model, and one that doesn't.

**Model ID.** Claude Opus 5.6 is `claude-opus-5-6`. Claude Haiku 4.5 is `claude-haiku-4-5@20251001`. Code arriving from Claude Models on Google Cloud (Anthropic managed) would have `claude-haiku-4-5-20251001`; for models earlier than Claude 4.6, the hyphen before the snapshot date changes to `@`.

**Context window.** Claude 4.6 and later models, plus Claude Mythos Preview, get 1M tokens on this offering, and the rest get 200k. That puts Claude Opus 5.6 at 1M tokens and Claude Haiku 4.5 at 200k.

**Payload size.** Agent Platform's 30 MB limit on request payloads applies to both. A request with large documents or many images might reach 30 MB while still under the token limit.

**Data retention for Claude Opus 5.6.** This model is a Covered Model, and Covered Models require 30-day data retention unless you qualify for zero data retention with them. Your account team can tell you whether you do. For Claude Opus 5.6, the requirement is met by turning on data sharing, which opens your prompts to that model, and its responses, to Anthropic. Until then, its requests return a 403 error that includes `requires data sharing`, except in projects approved to use it with zero data retention. If you need zero data retention, keep data sharing off and contact your Google Cloud or Anthropic account team.